A greenhouse-monitoring agent changes its tools mid-conversation by defining them inside messages, and that works on the Claude API. A grower now asks for a deployment on Claude in Amazon Bedrock (`bedrock-mantle`), and another for Google Cloud Vertex AI.

Two betas are involved, with different reach. Inline tool definitions (`inline-tools-2026-09-15`), an append-only form under preserved thinking (the check on replayed `thinking` blocks), are documented for the Claude API, Claude Platform on AWS, Claude Models on Google Cloud (Anthropic managed) and Microsoft Foundry. Neither `bedrock-mantle` nor Vertex AI is on that list.

By-reference tool changes, under beta `mid-conversation-tool-changes-2026-07-01`, are documented for those same four platforms and also for Claude in Amazon Bedrock (`bedrock-mantle`) and Google Cloud Vertex AI. For the two new deployments, the by-reference beta is the documented option.